Getting setup to run again while replacing a setup-created certificate authority on a Claude Enterprise MCP tunnel depends on your tool. With Argo CD, trigger a manual sync. With Helm, upgrade to the same recorded chart version and digest, editing nothing further, and then check the rollout. This example assumes the install name `mcp-tunnel`:

```bash
helm upgrade mcp-tunnel \
  oci://us-docker.pkg.dev/anthropic-public-registry/charts/tunnel:<chart-version>@<chart-digest> \
  -n mcp-tunnel \
  -f values.yaml &&
  kubectl -n mcp-tunnel rollout status deployment/mcp-tunnel
```